Any harness that runs a Claude app over test inputs, whether a plain Python script, a CLI or a pytest suite, can feed an eval report once its output is converted by a thin adapter. The adapter's whole job is to emit `results.jsonl` and `traces/` in the expected shape. That shape is the only contract the report in `/claude-api build-eval` depends on, so the harness itself is kept.